Tap and hold is the gesture that launches Claude for iOS from the Lock Screen. It works on iOS 18 and above, provided the user has first customized the Lock Screen to include the app's shortcut in one of the two circular slots at the bottom. The shortcut that responds to this tap and hold is called "Open Claude".